**Worked example: bringing a mobile app to Horizon OS with the Meta VR plugin**

Suppose a team has a 2D Android app and wants a version for Meta VR that uses more than one window. The team adds Meta VR, a Claude marketplace plugin of agent skills for Meta VR and Horizon OS development, and assigns each part of the work to a skill.

*The port.* An existing mobile Android app being adapted for Meta VR is the case that `hz-android-2d-porting` is meant for. The skill guides porting Android 2D apps to Meta VR and Horizon OS, so the team turns to it for adapting input, laying out panels and meeting design requirements.

*The windows.* For the multi-window part, the team uses `hz-metavrx-layout-sdk`, which builds multi-window Meta Horizon OS experiences with the MetaVrx Layout SDK. The work can be done in Jetpack Compose or in React Native, and framework selection is one of the skill's topics. Setup, anchoring, semantic offsets and window promotion are others.

*The review.* At its UX design review, the team brings in `hz-immersive-designer`, for which such a review is a stated use. That skill guides the design of comfortable, intuitive VR/MR experiences for Meta VR and Horizon OS, and it addresses spatial layout, accessibility, interaction patterns and comfort guidelines.

*Other needs.* According to its listing, the plugin also helps a coding agent with project setup, Meta VR app debugging, performance analysis, Unity and WebXR workflows, Spatial SDK and Platform SDK integration, metavr device workflows and store submission checks.